Some code shapes can expose a program before a peer has proved who it is. Session objects get allocated and changed for unauthenticated peers, and error paths log, reflect or format attacker input ahead of authentication. An authenticated channel may carry unauthenticated diagnostic or control messages, while resumption or fast-path logic may execute application-adjacent code before authentication fully completes. Signatures, tickets and certificate chains can be parsed cryptographically with no identity established, and a dispatch table may register handlers for every state, leaving each to check state itself. These six make up the pattern list in step 3 of the Claude Security plugin's Early Reachability Audit.